A crossword-publishing app has a review agent, a cloud environment and a store of house-style notes, each in its own file. What's missing is something that joins them and runs at 3 a.m. Los Angeles time, while the team sleeps.

A deployment file does this. With the `ant apply` CLI command (version 1.30.0 or later), it is a Markdown file in `deployments/` that names the other resources by relative path:

```markdown
---
name: Nightly review
agent: ../agents/reviewer.md
environment_id: ../environments/cloud.yaml
resources:
  - path: ../memory_stores/review-notes.yaml
    access: read_write
schedule:
  type: cron
  expression: "0 3 * * *"
  timezone: America/Los_Angeles
---

Review any open pull requests. Start with the oldest.
```

`agent` is sent as `{type: agent, id, version}` and `environment_id` as the environment's ID. The `resources` entry attaches the memory store with `read_write` access. The cron `schedule` takes an `expression` and a `timezone`, and the prose becomes the message that starts each session.